**I still have `CLAUDE_CODE_OPUS_4_6_FAST_MODE_OVERRIDE` set in my shell profile. Does Claude Code do anything with it?**

On Claude Code 2.1.160 or later, it does nothing. That release, dated June 2, 2026, removed `CLAUDE_CODE_OPUS_4_6_FAST_MODE_OVERRIDE`, and the environment variable became a no-op, meaning that setting it has no effect. If a script or profile of yours counts on the variable to change behavior, it won't get that result on these versions, and you can delete the line. To confirm which version you are running, use `claude --version`.